Every Monday, a regional manager for a chain of shoe shops waits for an analyst to refresh a chart of returns by store. By Wednesday the numbers are stale again, and she cannot write database queries herself. Claude Dashboards, released in beta on paid plans on October 8, 2026, addresses both problems. According to Anthropic's changelog, a user asks a question in plain language, and Claude builds the dashboard and keeps it current as the data changes. With Claude Dashboards connected to the company's data platform, for example BigQuery, she can type something like "Show me returns by store." Claude builds the dashboard from that question. As new returns reach the data platform, Claude keeps the dashboard up to date, so she does not need a rebuilt chart each week.